**My runner already has the environment secret. Can the test script create sessions with it?**

The environment secret isn't accepted for that. In a Claude Code self-hosted environment, a public beta on Team and Enterprise plans where cloud sessions run on your own runner image, the secret only authorizes a runner to register with the environment. It doesn't authorize creating sessions.

Session dispatch uses a different credential. `claude -p ... --environment` and `claude -p ... --cloud` both need a claude.ai OAuth token, which you get by running `claude auth login` interactively on a long-lived CI host. Keep the secret for the runner process, which receives it through `SELF_HOSTED_RUNNER_ENVIRONMENT_SECRET`.